A developer on an e-learning product is writing a scheduled job and needs a signed statement of how far the organization's record of Anthropic access events has grown at this moment.

On Claude Platform this statement is the checkpoint of the Access Transparency transparency log, a beta feature for eligible customers that is read through the Compliance API. A checkpoint commits to every entry so far through a Merkle tree hash. The latest one comes from `GET /v1/compliance/transparency_log/checkpoint`:

```bash
curl --fail-with-body -sS \
  "https://api.anthropic.com/v1/compliance/transparency_log/checkpoint" \
  -H "x-api-key: $ANTHROPIC_COMPLIANCE_ACCESS_KEY" \
  -H "anthropic-version: 2026-10-21"
```

The key is a Compliance Access Key with the `read:compliance_activities` scope. A parent-organization key must also pass the `organization_id` query parameter, naming one child organization. Until the first Access Transparency event after enablement is recorded, the endpoint returns `404`.